**Half my team develops on macOS. What should they change in the `/workspace` samples for self-hosted Claude Managed Agents workers?**

They need a different directory and a fully written-out path. The macOS root volume is read-only, which keeps `mkdir` from creating `/workspace`, so the working directory becomes `~/workspace`. Create it before starting the worker.

The catch is that the SDK doesn't expand `~`, so the tilde form can't go into the worker's settings as is. Have the shell print the full path:

```bash
echo ~/workspace
```

Then use that output wherever a sample says `/workspace`, for example as the `workdir` argument of `EnvironmentWorker` in the Python SDK. Self-hosted Managed Agents workers are in beta.